`betas` is an optional argument, of type List of String, on the `anthropic_beta_claude_tag_bundle_targets` data source of the Anthropic Terraform provider (public beta). Its values are sent in the `anthropic-beta` header. They are additions rather than replacements: the data source always sends `experimental-claude-tag-2026-10-21`, the provider's own `betas` are sent as well, and the values listed in this argument go on top of both.

```hcl
data "anthropic_beta_claude_tag_bundle_targets" "example" {
  bundle_id = "capp_..."
  betas     = ["..."]
}
```